AWS account `915198916910` is the account from which Anthropic calls a customer-managed encryption key in AWS KMS that a Claude Platform workspace uses. It differs from `804820989669`, which assumes the IAM roles for Enterprise Frontier Safeguards customer-owned storage on Amazon S3 (beta). If a workspace uses such a key and your resource control policy (RCP) statement denies AWS KMS actions to principals outside your AWS organization, add `915198916910` to the exception as well as `804820989669`.